**There's an accounting routine I repeat over and over, and I'm no programmer. Does Rillet have a way to hand that off?**

The feature for this is Aura Flow. Rillet is an agentic ERP (enterprise resource planning system) powered by Claude, and Aura Flow is what its Claude Marketplace listing offers for delegating recurring accounting work. You describe the accounting process in plain English, and Aura Flow executes it on schedule. Every step of the execution is logged, which leaves a record of what was done. So the handoff begins with your own description of the routine, written in ordinary language.